**Q: The new connect token for our Claude Enterprise MCP tunnel is in its own Kubernetes Secret. How do I get the Helm install to use it, and what's my way back if it fails?**

The setting is `tunnel.connectTokenSecret` in your values (`values.yaml`). Write down the name that it holds now, set the new Secret's name there, and apply the change. Then wait for two things: no old pod remains, and each new pod is Ready, which here means connected to Anthropic.

The recorded name is your fallback. If the new pods don't become Ready, keep the old token active, put the old name back in `tunnel.connectTokenSecret`, and apply that change. These steps are for installs where you create the token's Secret yourself.